Two requests reach the engineer who runs a bakery-wholesale ordering assistant: let a product analyst read stored conversations, and keep review files for five years. His first idea is to open the AWS console and adjust the bucket policy and a lifecycle rule by hand.

After an Enterprise Frontier Safeguards (EFS) storage stack is deployed, the S3 bucket's configuration, the bucket policy, the KMS key's policy, the roles and their policies must not be edited. The single exception is setting `ReviewExpiryDays`, the number of days after which review files expire. He sets it by rerunning the CloudFormation deploy command with one more entry in `--parameter-overrides`:

```bash
ReviewExpiryDays=1825
```

Lowering the number from its default of 2555 can expire older files already in the bucket. The analyst's request needs no change to the stack: read access to transcripts and review files is granted in that user's own IAM policies.